**Q: Does Anthropic's API course cover retrieval, like embeddings and splitting up documents? Or is it embeddings only, with no keyword-style search?**

It covers embeddings and lexical search. In the Claude Academy course "Building with the Claude API", the relevant section is "RAG and Agentic Search", where RAG means Retrieval Augmented Generation. The lessons are "Introducing Retrieval Augmented Generation", "Text chunking strategies", "Text embeddings", "The full RAG flow", "Implementing the RAG flow", "BM25 lexical search" and "A Multi-Index RAG pipeline". Splitting documents falls under the chunking lesson, and the BM25 lesson handles lexical search. The RAG flow is treated twice, first as a whole and then as an implementation.